Between the last lesson and the completion badge of Claude Academy's course "Model Context Protocol: Advanced Topics", a learner meets one more step, a quiz with a listed length of 8 minutes. No other quiz appears earlier in this course on the Model Context Protocol (MCP). It belongs to the part "Assessment and next steps", and its title is "Assessment on MCP concepts".